**Q: Am I right that Anthropic's datapack-builder skill leans on another skill for the spreadsheet work?**

Yes. The datapack-builder skill, part of Anthropic's Investment Banking plugin, tells Claude to rely on the xlsx skill whenever an Excel file is created or changed. The instruction is flagged as important and reads: "Use the xlsx skill for all Excel file creation and manipulation throughout this workflow." It applies to the whole process of building a financial data pack, with no stage exempted. The datapack-builder skill also takes its mandatory font colors (blue for inputs, black for formulas, green for links to other sheets) from the xlsx skill.